**A plugin works with `--plugin-dir` but breaks after install**

A plugin author who tests with `claude --plugin-dir` may see everything work, then get errors about a path like `../shared-utils` after installing the plugin. The cause is the plugin cache: on install, Claude Code copies the plugin there and runs it from the copy, where a reference that leaves the plugin's directory resolves to nothing. To repair it, either bring the shared files into the plugin directory or place a symlink inside that directory and reference them through it.